**Q: How big can my MCP tool's result get before Claude cuts it off? I assume the limit is the same everywhere.**

It isn't the same everywhere. The cap is set by the host, meaning the application that calls your tool, and hosts differ. The payload-budgeting reference of the `build-mcp-app` skill, part of the mcp-server-dev plugin in anthropics/claude-plugins-official, gives these limits on tool-result text: claude.ai and Claude Desktop truncate at roughly 150,000 characters, while Claude Code caps at about 25k tokens. Note that the units differ, with characters for the first two hosts and tokens for Claude Code. Both figures are approximate, so a server should leave headroom below them.